The largest term of the latency equation, the breakdown of a task's wait into its component parts, is what a latency profile of a Claude API workload should name, together with the evidence for it. Figures in seconds may appear only where something was actually timed. A proposed change that has not been timed gets a relative size instead: largest, medium or small. That rule keeps an estimate from looking like a measurement.